**Keeping a Claude Code rule through compaction**

Suppose a team convention must hold for an entire long Claude Code session, including after the conversation is summarized to fit the context window. A path-scoped rule or a rule in a subdirectory can be summarized away at that point. To prevent this, move the text into the CLAUDE.md at the project root, or save it without `paths:` frontmatter in the project-root `.claude/rules/` directory.